An astronomy club's stargazing planner uses Claude with no web search at all, so the search count in its eval report is clutter. The volunteer developer wants to see only cost and output length.

The optional `perf_fields` array (`PerfField[]`) in `state.json`, hillclimb state schema v2, selects which runtime fields a Claude API hillclimb report surfaces. When it is absent, the renderer falls back to a default set: `cost_usd`, `in_tokens`, `out_tokens`, `web_searches`, `tool_calls` and `latency_s`.

Each entry has an `id`, plus an optional `label` and `unit`:

```json
"perf_fields": [
  { "id": "cost_usd", "label": "Cost" },
  { "id": "out_tokens", "label": "Output", "unit": "tokens" }
]
```

No custom adapter is needed. The built-in one passes `perf_fields` through from `.claude/hillclimb/<flow>/_state.json` when present, so writing the array in that file overrides the columns.